**Q: After my MCP client asks for resource templates, do the templates sit at the top level of the reply, or is there a wrapper?**

There is a wrapper. In the Model Context Protocol 2026-07-28 schema, a server's successful response to a `resources/templates/list` request is a `ListResourceTemplatesResultResponse`, a JSON-RPC envelope with three fields:

```ts
interface ListResourceTemplatesResultResponse {
  jsonrpc: "2.0";
  id: RequestId;
  result: ListResourceTemplatesResult;
}
```

The `jsonrpc` value is always `"2.0"`, `id` is a `RequestId`, and `result` holds a `ListResourceTemplatesResult`. The templates themselves are in that inner object, in its `resourceTemplates` array, so your client reads them from `result.resourceTemplates`. This type describes the success case only; an error arrives as a `JSONRPCErrorResponse`.